If you want Anthropic to choose which model retries a refused Claude API request, you can leave the choice to the refusal's category. The mapping from category to model is defined per requested model and may change over time. You give up control of the fallback model's settings, since only a list of named models has entries that hold them. This option is default routing in the server-side fallback beta (`server-side-fallback-2026-07-01`), requested like this:

```json
{"fallbacks": "default"}
```